An appellate lawyer is preparing for argument on a point where the courts have not agreed. He needs to see what supports his position, what undercuts it, and what the other side is likely to cite as the governing test.

These are the questions that the CoCounsel Legal plugin for Claude is suited to. It runs Westlaw Deep Research for CoCounsel Legal subscribers and handles questions answerable from materials such as caselaw, statutes, regulations and secondary sources. Suitable examples include:

- how courts have ruled on an issue, or what authority supports or challenges a position
- the elements or defenses of a claim, or the governing standard in a particular jurisdiction
- how a statute, regulation or doctrine is being interpreted and applied
- the arguments on both sides of an unsettled question

He can ask for both sides of his issue and receive a fully cited report.